**Q: Should I call `skills/get` on every skill after `skills/list`? If not, what's it for?**

Don't. Under SEP-2640, the MCP Skills Extension proposal (created 2026-04-23), `skills/get` is never a step a host must take to complete an entry that `skills/list` already returned, because listed entries are complete manifests.

The method returns one skill's entry by URI and covers two cases the listing does not serve. The first is refreshing a single skill's entry without enumerating the whole catalog again, typically after a digest mismatch. The second is obtaining the entry for a skill that a partial listing left out, for example when a user hands over a URI such as `skill://acme/billing/refunds/SKILL.md` that the host has never seen listed.